It is a site reliability engineer's week on call. An alert has fired, an application is responding slowly, a container cluster is misbehaving, and his manager has separately asked why the cloud bill looks high. His company monitors its systems with New Relic, and he would rather handle all of it without leaving his command line.

The marketplace listing for the New Relic plugin for Claude Code names tasks that cover each item. It says users can investigate APM (application performance monitoring) performance, analyze cloud costs, debug Kubernetes, write queries in NRQL (New Relic Query Language) and respond to alerts, "all from your terminal using New Relic telemetry data."

For him, the slow application falls under APM investigation, the cluster under Kubernetes debugging, the bill under cost analysis and the page under alert response. He can find the plugin in the Claude plugin marketplace at claude.com/marketplace/plugins/newrelic.